**Q: I was told Claude Desktop always forces the gateway URL to match the bootstrap server's origin. We're adding `bootstrapOidc` for our identity provider. Do we have to move the gateway onto the same host?**

No. That rule, called origin pinning, applies only when `bootstrapOidc` isn't set. Once you supply `bootstrapOidc`, your bootstrap server (the HTTPS endpoint that returns each user's configuration) and your gateway are independent hosts that you control, so origin pinning is disabled. The response can then name any HTTPS host.

This has a security cost. In this mode, the integrity of the bootstrap server is the only control on where Claude Desktop sends inference traffic. Treat a compromise of the endpoint as a credential compromise: restrict who can deploy it, and log every response.